A developer at a grocery delivery company moves a network-sync job from an office machine to a new build server. The organization already restricts Claude traffic to known addresses. The new server has both an IPv4 and an IPv6 address, and only an IPv4 range for it was ever recorded.

Two rules of the Admin API's IP allowlist endpoints (beta, header `anthropic-beta: admin-ip-allowlist-2026-10-22`) apply. First, while the allowlist is on, requests to these endpoints must be sent from an address that is on the list. Second, IPv4 and IPv6 each need their own range, so an entry such as `203.0.113.0/24` does not cover IPv6 traffic.

Before moving the job, the developer should run an update from the office machine, which is still listed, and include an IPv6 range such as `2001:db8::/48` alongside the existing ranges.